**Threads sat idle for ages. Can I fix it from timestamps alone?**

*Looking at event times for a finished Claude Managed Agents dynamic workflow run, there's an obvious gap before the last phase. I'm only planning to adjust my own client code, so surely I can skip the workflow?*

Read it first. Event timings in Managed Agents (beta) show when each phase and thread ran, but not what the workflow made them wait for. Reading the workflow comes before any change aimed at quality, cost or speed, even when the timings seem conclusive or the edit is in your own code.

Begin with what costs no paid turn: `workflow_run.created`, each thread's first input, and workflow-defined agents' `system`. Then ask the agent to print the workflow, which is a paid turn. If you skip that, treat your fix as an inference.